**Status timing with async tools**

Async tools in Claude Managed Agents (beta) work with the statuses, stop reasons, and event types that already exist. What they alter is the point at which a thread's status changes. A thread stays `running` in three situations: the agent responds, a script computes, or the server runs a call. It stays so even when a different call waits on you. The session goes idle only when no thread is `running`.